`completed` set to `false` on an Activity Feed entry means that an Admin API request to sign a Claude Enterprise member out everywhere (in beta) stopped partway. Such a partial request is visible in the Activity Feed and is absent from the audit log. Sign-outs that finish show up in the feed too, as `org_user_trusted_devices_revoked`, along with counts of the trusted devices and sessions that were ended. All of this applies when the organization has the Compliance API.